**My custom async tools work fine with the sample Python loop. Adding a server tool should just be one more entry in `tools`, shouldn't it?**

It takes more than that. Anthropic's sample loop for async tools on the Claude Messages API is written for your own custom tools and the `wait` tool. Requests that include server tools have extra cases, and the sample leaves them out to stay short. The MCP connector and programmatic tool calling need those same cases. One example is ending a call early when the last response has a server tool call or an MCP connector call with no result. Add the cases yourself, because the programs in the tutorial "Build an async tool loop" omit them too.